The `--access-token` flag on `ant auth print-credentials` makes the `ant` CLI, the Claude API's command-line tool, output the access token from your sign-in. Wrapped in shell command substitution, that output becomes a bearer token, so cURL can call the Messages API without an API key. Sign in with `ant auth login` first.

```bash
curl https://api.anthropic.com/v1/messages \
  -H "content-type: application/json" \
  -H "Authorization: Bearer $(ant auth print-credentials --access-token)" \
  -H "anthropic-version: 2026-10-21" \
  -d '{
    "model": "claude-opus-5-6",
    "max_tokens": 1000,
    "messages": [{"role": "user", "content": "Explain what a heat pump does."}]
  }'
```